Ask Aya holds back on some legal matters by design. The tool is an AI support system for domestic workers, built on Claude by the National Domestic Workers Alliance (NDWA). According to NDWA senior director of product Laura Liibbe, the organization makes sure Ask Aya isn't giving significant input when someone might need an attorney. She added: "On immigration, we've carefully guard-railed what Ask Aya answers and instead refer people to human entities we trust."